`project_ids[] cannot be combined with user_ids[].` is a 400 `invalid_request_error` message from the Claude Compliance API's `GET /v1/compliance/apps/sessions/remote`, which lists sessions that run in the cloud. It appears when one request filters by project and by user together. A sibling message from the same endpoint, `project_ids[] requires exactly one organization_ids[] value.`, appears when the project filter is sent with no organization ID or with several. Remove `user_ids[]` for the first, supply a single `organization_ids[]` value for the second, and then resend.